Claude Models on Google Cloud (Google managed) and Microsoft Foundry (hosted on Anthropic) match the Claude API's model coverage for compaction with preserved thinking, the beta that lets thinking stay valid in turns kept after an API-written summary. Both platforms support it through the Messages API on Claude Fable 5.2, Claude Mythos 5.2, Claude Fable 5.1, Claude Mythos 5.1, Claude Opus 5.6, Claude Opus 5.5, Claude Sonnet 5.6, Claude Sonnet 5.5, and Claude Haiku 5.5.